A JWT with `sub` of `repo:acme-corp/api` and `ref` of `refs/heads/main` makes the expression below `true`. Changing `ref` to `refs/heads/dev`, or using a `sub` with another beginning, does not.

```text
claims.sub.startsWith("repo:acme-corp/") && claims.ref in ["refs/heads/main", "refs/heads/release"]
```

Both values are read from `claims`, the only variable provided, which maps the whole decoded claim set and exposes nested objects as nested maps. In Claude Platform's Workload Identity Federation, such a Common Expression Language (CEL) expression is a rule's `condition` matcher.